Priya maintains a mobile app with three teammates, and small pull requests often sit for a day because nobody has time to take a first look. She has heard about Claude Approvals and wonders whether it will read the code for her.

The agent she wants is Code Review, a Claude Ship agent that can review each pull request automatically. Claude Approvals, also part of Claude Ship, is a different agent: a GitHub check that reports who still has to approve, following a policy file at `.claude/approvals.yml`. Approvals is in public beta on Team and Enterprise plans and works on github.com, including GitHub Enterprise Cloud.

The two interact. If Priya later adds an Approvals policy, automatic reviews normally stop on pull requests whose changed files are each under a directory with a policy file, unless a rule for those files names the `claude/code_review` classifier.